A cell biologist with no engineering background assumes that only people who invent new instruments make real discoveries, and he wonders whether his lab can compete. The "Balance Logic and Technology" principle of the Intuition Pumps skill, found in Anthropic's bio-research plugin, says otherwise: novel biology can come from new tools or from clever application of existing tools. In the skill's vocabulary, technology means building something new, such as developing base editors or super-resolution microscopy. Logic means putting available tools to novel use, such as using CRISPR for deep mutational scanning or applying AlphaFold to identify protein functions. The skill adds a caution for the second route: carrying an already widely applied tool to a new system risks crowding and incremental results.